**Q: I assumed that once I learned to write good prompts for Claude, I'd be ready to ship. A colleague says that's only half the job. What's the other half?**

Your colleague means prompt evaluation. Reliable AI applications built on Claude depend on two practices that complement each other. The first, prompt engineering, is the set of techniques for writing better prompts. The second, prompt evaluation, measures how well those prompts actually work.

Writing a good prompt is the starting point. Engineering improves the wording and structure, but it cannot tell you whether the result holds up. Evaluation supplies that answer through automated testing with objective metrics. For an application that has to be dependable, plan on learning and using both.